The top-level `System` value of `MessageCreateParams` is left alone when a `SystemMessageParam`, the Anthropic C# SDK's mid-conversation system message, joins `Messages`. Both Claude API requests below send `System = "You are a code reviewer."`. The new instruction appears only in the list, right after a user message and as its last entry.

```csharp
List<MessageParam> messages = [new UserMessageParam { Content = "Review process() in utils.py." }];
var first = await client.Messages.Create(new MessageCreateParams
{
    Model = "claude-opus-5-6", MaxTokens = 1024, System = "You are a code reviewer.", Messages = messages,
});

messages.Add(new AssistantMessageParam { Content = first.Content.Select(b => new ContentBlockParam(b.Json)).ToList() });
messages.Add(new UserMessageParam { Content = "Now review the calling code." });
messages.Add(new SystemMessageParam { Content = "From now on, include type annotations." });

var second = await client.Messages.Create(new MessageCreateParams
{
    Model = "claude-opus-5-6", MaxTokens = 1024, System = "You are a code reviewer.", Messages = messages,
});
```